**Hi, new here! My first dream in Claude Managed Agents says `completed`. Did it update my agent's memory, or is there something I still have to do?**

The next step is yours. A dream (research preview) writes its reorganized memories to a separate store and leaves the input store unmodified. At `completed`, the `memory_store` entry in the dream's `outputs` array references that new store, fully populated. It is an ordinary memory store in your workspace, so review it with the Memory Stores API or in the Claude Console.

If the result looks good, attach it to future sessions as a `memory_store` resource. It can replace the input store or sit alongside it. If you don't want it, discard it by deleting or archiving the store.